**A bookkeeping agent's script gets different errors on different keys**

A developer builds a bookkeeping assistant whose agent runs a helper script in the cloud. The script calls the Claude API, and one request returns different status codes depending on the key supplied.

The explanation lies in Claude Managed Agents (beta, header `managed-agents-2026-04-01`). Certain Claude API calls fail when they originate inside a `limited` cloud sandbox. The error depends on who owns the key: the session's organization or another organization. A file upload, for instance, returns 404 when another organization owns the key.

To diagnose a failure, the developer notes what the call does and whose key it carries, then compares both against the documented tables of failing calls. Those tables are not exhaustive, so a call missing from them can still be rejected by the API.